Social studies standards are state-specific, so the content scope of a differentiated lesson depends on where the teacher works. A Texas lesson takes TEKS as its main scope reference, a California lesson takes the HSS Framework, and a New York lesson takes Passport to Social Studies. If the state has not been given and cannot be inferred, the instruction to Claude is to ask the teacher. This rule comes from `references/social_studies.md` in Anthropic's `k12-lesson-differentiation` skill.